**Q: Auditing our model dependencies. For Claude Mythos 5, give me launch date, status, end of life and successor.**

- **Released:** Claude Mythos 5 came out on June 9, 2026.
- **Status:** It is Active (verification required), so verified organizations can still use it.
- **Retirement:** The commitment is "not sooner than June 9, 2027." Record that as the earliest possible retirement date, not as a scheduled shutdown.
- **Successor:** Claude Mythos 5.2 is the current Mythos model.

For the upgrade column of your audit, Anthropic provides a migration guide that covers what changes when moving from Claude Mythos 5 to Claude Mythos 5.2. Your code references the older model if it sends `claude-mythos-5`, or `anthropic.claude-mythos-5` on Amazon Bedrock.